Before widening what the Claude Enterprise MCP tunnel proxy may reach, ask whether the rejected MCP server address is legitimate. A Kubernetes Service range outside RFC 1918, for example `100.64.12.0/22`, qualifies. In that case the `IP validation failed` message from `mcp-proxy` is resolved by listing the tightest range containing the address in `upstream.allowed_ips`, together with the private ranges other servers use. IP validation stays enabled, because `0.0.0.0/0` or `disable_ip_validation` would strip the proxy's defense against server-side request forgery.